Asking Claude to build a feature for a Wix CLI app is the action that starts the development process, for example with "Build a site widget that displays a product carousel". The request causes an orchestrator skill, which picks the extension type and coordinates implementation, to activate on its own. That is how the Claude marketplace listing describes development with the Wix plugin, where CLI stands for command-line interface.